Having seen that Claude Opus 5.6 and Claude Sonnet 5.6 are written up in one shared document, the developer of a fitness coaching app assumes the same holds for Claude Opus 5 and Claude Sonnet 5. He tries to guess a combined address to put in the team's notes.

Those two models are documented separately. A system card is the detailed documentation Anthropic provides for a Claude model, and here each model has one of its own. The Claude Opus 5 System Card is at https://www.anthropic.com/claude-opus-5-system-card. The Claude Sonnet 5 System Card is at https://www.anthropic.com/claude-sonnet-5-system-card. The notes therefore need two links, one per model. Both cards appear as individual entries on the Model cards page of the Claude Platform documentation, at https://platform.claude.com/docs/en/resources/overview.